Runs of a marathon-results collector take minutes, and nobody knows which browser step is slow. The team has been guessing with a stopwatch.

An `execute` override times every call in the browser toolset of Claude Platform's TypeScript and Python SDKs (beta). In TypeScript, the body of `protected override async execute(ctx, name, input)` on the driver subclass is:

```typescript
const started = performance.now();
const result = await super.execute(ctx, name, input);
log.info(`${ctx.toolUse?.id ?? "-"} ${name} ${Math.round(performance.now() - started)}ms`);
return result;
```

Each line shows the call's ID (or `-`), the `name` of the member, which is the browser action, and the elapsed milliseconds. `log` is the team's logger. Python uses `def execute(self, context, name, input)`, measures with `time.monotonic()`, and reads the ID as `context.tool_use.id if context.tool_use else "-"`. In both languages the override counts every member as implemented, so unserved members must be switched off in `configs`.